**How is the nonprofit material on Claude Academy organized? I manage programs and evaluation, not fundraising.**

Your areas have their own groups. Under the heading "Work smarter with Claude," the Claude for nonprofits collection sorts its resources into five groups:

- Fundraising and development
- Programs and volunteers
- Measurement and evaluation
- Finance, strategy, and governance
- Communications and marketing

For your role, "Programs and volunteers" and "Measurement and evaluation" are the two to open. The collection also covers connecting the tools your organization uses, under the heading "Connect your nonprofit tools."